A pricing calculator inside an agency's proposal tool has a checkbox called "regional endpoint, +10%" that applies to every Claude route. A developer preparing an estimate for a knitting-pattern explainer on the first-party Claude API isn't sure whether to tick it.

He should leave it unticked and narrow what the checkbox covers. The 10 percent premium over global endpoints applies to regional and multi-region endpoints on Amazon Bedrock and Claude Models on Google Cloud (Google managed), starting with Claude Sonnet 4.5, Claude Haiku 4.5, and Claude Opus 4.5. The first-party Claude API is global by default, and its data residency options are priced separately: for Claude 4.6 and later models, US-only inference with `inference_geo: "us"` carries a 1.1x multiplier on all token pricing categories. That deserves its own calculator field.